Every workspace using the Enterprise Frontier Safeguards beta needs a destination for its encrypted prompts, responses, and model reasoning, and that destination can only be storage you own. You can't leave it blank. The control for it sits on the workspace's **Enterprise Frontier Safeguards** card and is labeled **Sealed Safety Data storage**, after the name of the data it routes.